The owner of a small landscaping company keeps losing good staff and doesn't know why. He has no HR department, and his employees say little when he asks them directly.

Pacific Community Ventures (PCV), a community lender, addresses this problem for the owners it serves. According to the Claude case study on PCV, it used Claude to synthesize anonymized worker feedback for small business owners. That created feedback loops to strengthen retention and job satisfaction, a practice the case study says is often out of reach for small business owners.

The reasoning given is that workers tell an anonymous survey things they would never say to their boss. PCV packages the responses, with names stripped out, into feedback that owners can act on. Chief Data Officer Sachi Shenoy said sharing it back with owners "has been game-changing for them."